File expiration, a section of the page at `https://platform.claude.com/docs/en/build-with-claude/files.md`, is what to read before treating Claude Files API expiry as part of data handling. Expiry is set at upload with `expiresInSeconds`, which in the Anthropic Java SDK is a method on the `FileUploadParams` builder. It makes later messages that reference the expired file fail, but it isn't a guaranteed-deletion control.